Before relying on the Claude API to summarize a growing conversation automatically, check the request's model ID. The Haiku options are `claude-haiku-4-5-20251001` and `claude-haiku-5-5`. For Sonnet, `claude-sonnet-4-6`, `claude-sonnet-5`, `claude-sonnet-5-5` and `claude-sonnet-5-6` qualify. Opus coverage consists of `claude-opus-4-6`, `claude-opus-4-7`, `claude-opus-4-8`, `claude-opus-5`, `claude-opus-5-5` and `claude-opus-5-6`. Mythos contributes `claude-mythos-preview`, `claude-mythos-5`, `claude-mythos-5-1` and `claude-mythos-5-2`, and Fable adds `claude-fable-5`, `claude-fable-5-1` and `claude-fable-5-2`. Those 19 IDs are the models supported by threshold compaction, which is in beta.